Change management, rather than technical setup, was the larger investment when one nonprofit brought in Claude. Its IT Manager put the explanation this way: "AI requires a fundamentally different way of thinking about how to approach work, and that shift takes time." By comparison, the same manager called the technical implementation straightforward. The speaker was Regan Marshall of YMCA South Australia.